A community radio station needs an endpoint for listener song requests. The volunteer building it wants a coding agent on Claude Sonnet 5.6 to write everything itself, ask Claude Opus 5.6 for direction when stuck, and hand nothing off to other agents.

Claude Managed Agents (beta) covers this with an advisor, a model that the agent's primary thread consults mid-turn. In the Python SDK:

```python
agent = client.beta.agents.create(
    name="Backend engineer",
    model="claude-sonnet-5-6",
    system="You implement backend features end to end.",
    multiagent={
        "type": "multiagent_20261001",
        "advisor": {"type": "enabled", "model": "claude-opus-5-6"},
        "subagents": {"type": "disabled"},
        "workflows": {"type": "disabled"},
    },
)
```

The last two members matter. `subagents` and `workflows` are on by default, so leaving them out of the block does not turn delegation off; each needs an explicit `{"type": "disabled"}`. Claude Opus 5.6 is a redacted advisor, which means the agent reads the advice while the volunteer's client cannot.